**Hosts the Claude Tag console refuses**

Four kinds of address are turned away when you connect an authorization server in Claude Tag: bare IP addresses, names on a private network, hosts that Anthropic owns, and cloud token-exchange hosts. What works is an HTTPS address with a domain name that can be reached from the internet, for instance `https://auth.example.com/oauth2/token`. These rules apply to the token endpoint, the URL where Claude trades its identity token for your access token.